An insurance brokerage's product manager sketches a toggle beside each recipient of an employee's homemade Claude extension: switch it off to take the extension away, switch it on to hand it over. A green "has access" badge sits next to every name.

Neither element can be built as drawn on the Plugins API for Claude Enterprise. The recipients are shares, which exist only on member-owned plugins, and this API treats them as read-only. It lists them with `GET /v1/organizations/plugins/{plugin_id}/shares` (scope `read:plugins`) and has no call to create, edit or revoke one, so the toggle has nothing to send.

The badge overstates what the list shows. A listed share gives access only while that kind of sharing is turned on for the organization in claude.ai. A label such as "shared with" describes the record accurately, whereas "has access" may be wrong.